A mobile game studio has a script that asks an agent to push a build to staging and write patch notes while it waits. To decide when the agent has finished, the script waits ten seconds after the latest message and quits.

Claude Managed Agents (beta, header `managed-agents-2026-04-01`) gives a direct signal. With async tools, where a custom tool runs in the background while the conversation continues, the client reads the session's event stream for `session.status_idle` and checks its stop reason. The Python tutorial client handles it like this inside its `match event.type` block:

```python
case "session.status_idle":
    if event.stop_reason.type != "requires_action":
        print(f"Session idle: {event.stop_reason.type}")
        break
```

An idle event with `requires_action` means a tool call waits on the client, so reading continues. When the stop reason is `end_turn`, the program's last output line is `Session idle: end_turn`, which tells the studio that the turn is over.